**Q: If I ship a new prompt for my Claude Managed Agent and results get worse, how do I get back to the old one?**

Pin your sessions to the earlier version. Claude Managed Agents supports server-side prompt versioning, and the relevant calls are `agents.update` and `sessions.create`, where version pinning happens.

The Claude Cookbook's "Managed Agents tutorial: prompt versioning and rollback" (April 2026) runs the full cycle. It creates v1, evaluates it against a labelled test set, ships v2, detects a regression, and rolls back by pinning sessions to version 1. The tutorial also discusses where the review gate moves when prompts are not code. Mark Nowicki wrote it, and it is tagged Claude Managed Agents and Evals.